"Amazon Bedrock (`bedrock-runtime`)" is the label that Claude Platform feature pages use, in their Availability section, for Bedrock's endpoint with the `InvokeModel` and `Converse` APIs. The entry under that label shows whether the feature works on the endpoint. It should not be confused with `bedrock-mantle`, a separate Bedrock endpoint that uses the Messages API at `/anthropic/v1/messages` with SSE streaming.